`destination_id` is the only path parameter of the Claude API's Retrieve a Telemetry Destination endpoint, a beta organization endpoint. Its value is a string holding the ID of the telemetry destination (an OpenTelemetry export target) to read, and IDs of this kind begin with `tdst_`. The parameter fills the last segment of the path:

```
GET /v1/organizations/telemetry_destinations/{destination_id}
```